**Q: I inherited a Kubernetes cluster with an old Claude Enterprise tunnel from the research preview. What was that Helm chart called?**

In the MCP tunnels research preview, Helm chart 2 is named `mcp-tunnel`.

The same string, `mcp-tunnel`, is also the default install name in Helm commands for current MCP tunnel releases, so an install with that name isn't proof that you're on chart 2. Open the tunnel's page in **Organization settings > Tunnels** in claude.ai to confirm. The banner "This is a beta tunnel" appears for Helm chart 2 (or earlier) and for the research preview's Docker Compose file. A tunnel with that banner can't be upgraded in place and has to be replaced. Give the new install the name `mcp-tunnel-3` and run it next to the old one.